Replaying saved session content into a new Claude Managed Agents (beta) session can end in a 400 error if the saved material includes advice messages from an advisor model whose guidance was hidden from the client. The hidden advice was stored as a placeholder block, and clients are not permitted to send that block type in an event. Before sending, check the event's content for blocks of type `redacted` and leave them out.